Anthropic receives some data from the requests of self-hosted Claude Code sessions even when the proxy handling them is deployed in your network. Before forwarding a request, that proxy sends Anthropic a description of it, called a check, and gets back an answer on what to do. This is how the self-hosted Agent Proxy works, a feature in public beta, and the check is among the data that goes to Anthropic.